Zod schema validation in the Claude TypeScript SDK's beta tool runner does not catch every truncated tool input, since input cut off by `max_tokens` can still pass. When a turn holds a `tool_use` block and its `stop_reason` is neither `tool_use` nor `pause_turn`, stop before the runner executes the tool. One way is to throw a custom error that the retry logic rethrows.

```typescript
class TruncatedToolInput extends Error {}

const hasToolUse = message.content.some((b) => b.type === "tool_use");
if (hasToolUse && message.stop_reason !== "tool_use" && message.stop_reason !== "pause_turn") {
  throw new TruncatedToolInput(`tool input cut off by ${message.stop_reason}`);
}
```